**Q: A teammate sent me a plugin as a file. How do I get it into Cowork? The folder it was built from uses symlinks, if that matters.**

You don't need a marketplace for this. Open **Customize** in the Cowork sidebar, select **Plugins**, choose the upload option on the Plugins page, and select the plugin package.

The symlinks do matter. Symbolic links in a plugin or skill that you upload are refused or left out, so they shouldn't be in the package. Ask your teammate to pack the actual files that the links point to, and upload that version instead.